**Q: The summary text in my hillclimb report reads differently today than after the last round, and nobody on the team edited it. Bug?**

That is expected. The text comes from `summary.narrative` in `state.json`, the state file behind the hillclimb eval report in the Claude API skill. The field is a running executive summary in markdown, written by the model, and it is rewritten after every round. Wording that you read after one round is replaced once the next round finishes. The narrative is eventually finalized as a 4-part summary, so treat what you see in earlier rounds as the running version, and copy out any interim text that you want to keep.